The on-call engineer at an elevator-maintenance firm is writing a runbook entry titled "the technician assistant won't even start." She wants to list which problems with the outside parts-catalog integration can cause that. The assistant is built on Claude Managed Agents (beta), with the catalog attached as a Model Context Protocol (MCP) server, and two MCP-related conditions stop a session from being created.

First, the environment uses `limited` networking and the agent declares an MCP server whose host the environment does not allow; the call returns a 400 error. Second, an organization admin has turned off the MCP connector in the Claude Console, a setting that Amazon Bedrock does not offer.

A catalog outage or a rejected credential does not belong in this entry. In those cases the session starts, and a `session.error` event reports the trouble.